Approving one kind of Microsoft 365 connector action once, for example deleting files, and having Claude repeat it through the rest of the task became possible in Claude for Government release 2026.12.16.1. Some actions kept a prompt every time: sending email, sending Teams messages, and changing calendar events or automatic replies. The option needed Claude Desktop 19.28495.0 or newer and showed in Chat and Cowork when outside Auto mode, labeled **Allow for this task**.